The model ID `claude-fable-5-2` identifies Claude Fable 5.2 in Claude Messages API requests. It takes the place of `claude-opus-5` when production traffic or a fallback path leaves Claude Opus 5. In Python, the edit looks like this:

```python
model = "claude-opus-5"  # Before
model = "claude-fable-5-2"  # After
```

Both models use the same Messages API and tool use patterns. The new ID is only the first step, because some settings that Claude Opus 5 accepts, such as forced tool choice, return a 400 error on Claude Fable 5.2.